`finalMessage()` in the Anthropic TypeScript SDK internally handles every way a Claude stream can end: completion, error and abort. For that reason, code should not wrap the stream's `.on()` event listeners in `new Promise()` in order to wait for the end. Listeners can still be attached for display, while `finalMessage()` does the waiting:

```typescript
const stream = client.messages.stream({
  model: "claude-opus-5-6",
  max_tokens: 64000,
  messages: [{ role: "user", content: "Hello" }],
});

stream.on("text", (delta) => process.stdout.write(delta));
const message = await stream.finalMessage();
```